`results_streaming(batch.id).each`, called on `client.messages.batches`, yields one entry at a time from a Message Batch in the Claude Ruby SDK. An entry has two parts that a printing loop needs: `entry.result`, the outcome of the request, and `entry.custom_id`, the label assigned to the request at submission. Put the label on each printed line, as results arrive in any order.

```ruby
client.messages.batches.results_streaming(batch.id).each do |entry|
  result = entry.result
  puts "[#{entry.custom_id}] #{result.type}"
end
```